**Q: @Claude in Slack: no emoji, no reply, nothing. Where do I start?**

Total silence from Claude Tag has several possible causes, and three checks, done in order, separate them:

1. **Is the Claude app installed in the workspace?** Start typing `@Claude` and see whether Slack autocompletes to an app with an app badge.
2. **Is Claude in this channel?** Run `/invite @Claude` from the channel's message box.
3. **Is Claude Tag turned on for the channel?** Mention Claude again once it's invited. A reaction and a reply mean it's on, while a notice such as "Claude is disabled in this channel" needs the person who manages your organization's Claude account at claude.ai.